**Replaying on nearly every async result? Drop the server-side copy**

Logs that show a 404 and a full resend for most async tool results point to a mismatch of durations. The tool calls take minutes, while a Claude Messages API message thread (the beta behind `message-threads-2026-08-12`) is short-lived and may be gone before the late result, the call's delayed output, is sent. Each miss costs a failed request followed by a replay of the entire conversation. For a workload where that describes most late results, the conversation should go without a thread. In practice that means sending all messages and omitting the `thread` field.